Gideon teaches piano from home and has always made medical appointments by phone. His daughter suggests he find and book a doctor through Claude instead, and he asks her how many other people actually rely on the service behind it. The service is Zocdoc, and its listing in the Claude marketplace states a number: more than 20 million patients trust Zocdoc to find and book care. That figure is Zocdoc's own statement, and it counts patients of Zocdoc. The listing invites new users to join them. For Gideon, doing so means selecting "Add to Claude" on the Zocdoc page, telling Claude what care he wants, comparing ratings from real patients among in-network doctors, and booking an open appointment in the chat.